An empty reply from the Claude API is sometimes the intended outcome. When a call comes back at once with `content: []`, `stop_reason: "max_tokens"` and `output_tokens: 0` inside a complete `usage` block, nothing was generated and no output tokens were billed. A charge can still appear: if the marked prefix was not in the prompt cache yet, a cache write is billed just as it is for ordinary requests. This is how a prompt cache pre-warm, a Messages API request with `max_tokens: 0`, behaves.